**Tracing who changed a memory on Amazon Bedrock**

Each memory version in the beta Claude API on Amazon Bedrock records one change to a memory along with its author. The sample version returned when redacting points to that author through three IDs: a session ID starting with `sesn_`, a session thread ID starting with `sthr_`, and a tool use ID starting with `sevt_`.

```json
{
  "session_id": "sesn_011CZkZAtmR3yMPDzynEDxu7",
  "session_thread_id": "sthr_011CZkZVWa6oJjw1rgXZpnBt",
  "tool_use_id": "sevt_011CZkZHLu7fYzm1hXNPeRjv",
  "type": "session_actor"
}
```

This object, whose `type` is `"session_actor"`, is the value of the version's `created_by` field.